"Code execution" is the Claude setting to check when an individual user can't see skills or the Add option while trying to upload a skill such as `clinical-trial-protocol-skill`, the Clinical Trial Protocol Draft Generation sample skill. The user searches Settings for "Code execution" and makes sure it is on. On a Team or Enterprise plan, the user should contact their team admin about it.